Accountants at Noor's firm complain that the Claude pane pops up again in any workbook where they used it once. Noor administers the Claude for M365 add-ins on Amazon Bedrock.

When a user opens Claude in a file, Claude for Excel, PowerPoint, and Word mark that file with the `Office.AutoShowTaskpaneWithDocument` setting so that it reopens Claude automatically. Noor can stop the marking by adding `auto_open.default_on` to `disabled_features`, the add-ins' feature-control key, in the manifest or a bootstrap endpoint's response. The slug can't be set in the Enterprise Admin Console.

It changes a default and removes no feature, so users can turn auto-open back on in the add-in's settings. Files already marked keep reopening Claude until someone opens the file, turns off **In this file** under **Auto-open Claude** in those settings, and saves it.